**Which chart type goes with which mandatory chart**

A stacked area for revenue by product, stacked bars for revenue by geography, and a heatmap for DCF (discounted cash flow) sensitivity are three pairings fixed by the chart workflow of Anthropic's initiating-coverage skill. They are numbered chart_03, chart_04 and chart_28, and all three are marked mandatory. The Python code for them appears in Step 3, "Create Mandatory Charts", of the skill's Task 4 (Chart Generation). The skill lives in the equity-research plugin of the `anthropics/financial-services` repository on GitHub.